**Python example: adding a Google service account key to a Claude Tag Bundle**

*Could someone show a working Python SDK call for this? I can't tell where the Bundle ID goes.*

The Bundle ID is the first, positional argument, and the credential fields follow as keywords. This uses the Claude Tag API, which is in beta, limited to Claude Enterprise organizations, and called with an Enterprise Admin API key:

```python
from pathlib import Path
import anthropic

client = anthropic.Anthropic()

credential = client.beta.organization.claude_tag.bundles.credentials.create(
    "capp_011CZkZjLP1cWxj5EtMmdgbq",
    display_name="Cloud Storage reports",
    allowed_hosts=["storage.googleapis.com"],
    auth={
        "type": "gcp_service_account_key",
        "key": Path("service-account-key.json").read_text(),
        "scope": "https://www.googleapis.com/auth/devstorage.read_only",
    },
)

print(credential.id)
```

Swap in your own Bundle ID and key file. The call returns the new credential, and `credential.id` holds its ID, which begins with `apc_`. Because `path_prefixes` is omitted, the credential covers every path.